**How to Go from a Request to Listening with Spotify in Claude**

Spotify's plugin for Claude, found in the Claude marketplace on claude.com under the line "Music and podcast recommendations, just for you.", is meant to help people discover music, podcasts and audiobooks with recommendations personal to them. These steps follow a listener who wants music for a study session.

1. **Add the plugin.** The marketplace listing has an "Add to Claude" link, which opens in a new tab.

2. **Ask for music.** The listener says in the conversation that they want music for studying. Spotify responds by dropping suitable songs, artists or playlists into that conversation. A run or a party works the same way, and the request can also be for particular songs, artists, albums or playlists.

3. **Describe a vibe, if on Premium.** Here a vibe means the mood or feel the listener is after. A Spotify Premium listener can put it into words and receive a personalized playlist made to match. The listing names this feature specifically for Premium listeners.

4. **Play the result.** Playback of the requested songs, artists, albums or playlists happens in Spotify.

5. **Check and change the device.** The plugin shows where Spotify is playing. If the listener moves somewhere else partway through the session, they can switch devices and keep listening.

Of these steps, only the third carries a subscription condition in the listing's description of what the plugin does.